The connected-tool check in Claude Tag (Claude in Slack channels, Team and Enterprise plans) tests a tool connected with Claude's own account. In a new thread, ask:

```text
@Claude what can you access from this channel?
```

Then request something small that a read-only account can do. For an issue tracker:

```text
@Claude pull the five most recent issues from our issue tracker and post them here
```

A table's row count, the newest open support tickets, or a file found by name also work. It passes when the first reply lists the connected tools, the second returns data, and the tool's audit log shows the request under Claude's account.